A freelance editor is building a commercial out of several generated clips, and he wants to know what keeps the actor, the voice and the story consistent from one cut to the next. The narrative-arc reference in the QuickDesign skill names three connected layers that handle coherence in a multi-segment commercial, and each has its own job.

1. The reference image, a picture supplied to the video model, locks identity, wardrobe, location aesthetic and lighting feel.
2. The `--reference-audio` flag locks voice character across segments. The skill covers it further in `voice-continuity.md`.
3. The narrative arc is a planned 3-beat storyline of open, reveal and close, and it gives the cuts meaning.

For the editor, face and outfit belong to the first layer, voice to the second, and the reason for each cut to the third.